**Q: Our company has marketers, product managers and engineers. Did Anthropic give any idea of what each group could do with Claude Enterprise?**

It gave one example per role in its September 10, 2024 Claude Enterprise announcement. Anthropic said that combining expanded context windows with two Claude features, Projects and Artifacts, makes Claude an end-to-end solution for taking an initiative from idea to high-quality work output. Its examples were these:

- Marketers can turn market trends into a compelling campaign.
- Product managers can upload product specifications for Claude to build an interactive prototype.
- Engineers can connect codebases for help troubleshooting errors and identifying optimizations.